# Worked example: Excel stops responding during a Claude for M365 task

A user on Windows tells the IT administrator that Excel stopped responding at about 2 p.m. while Claude for M365 was editing a large workbook. Excel did not close. The administrator notes the time, the app and the symptom, then goes through three records.

**Event Viewer.** Under Windows Logs, then Application, there is an event 1002 for `EXCEL.EXE` close to 2 p.m. The administrator records it as a hang, which fits the user's report, and adds a caveat to the ticket: the link between 1002 and a hang rests on a Microsoft Q&A community answer, since no official Microsoft page names that event.

**Windows Error Reporting.** This Windows feature keeps a report for each crash or hang. The administrator starts with the signed-in user's location. An archived Microsoft Learn blog post says reports are usually saved at `%localAppData%\Microsoft\Windows\WER`, so the folder to open is:

```text
%LOCALAPPDATA%\Microsoft\Windows\WER\ReportArchive
```

Had the report been missing there, the next place would have been the machine folder, `C:\ProgramData\Microsoft\Windows\WER\ReportArchive`.

**Office Telemetry Log.** This log, which can list add-in CPU and runtime error events, has nothing for 2 p.m. Nobody had turned on `EnableLogging`, and Office leaves data collection disabled by default. The administrator enables the policy so that later events are recorded, and plans to check this folder after the next freeze:

```text
%localappdata%\Microsoft\Office\16.0\Telemetry
```

Meanwhile, the user is asked to name the sheet and range in each request and to split large changes into smaller ones.